The entity-compliance skill in Anthropic's corporate-legal plugin holds that a filing calendar depends on entity type, not just jurisdiction. It calls treating a "Delaware entity" as a single bucket a common and consequential error, because Delaware corporations, LLCs and LPs have different filings, different deadlines and different consequences for a miss. Claude is instructed to confirm the entity type from the entity table before computing or reporting a deadline, and never to copy a deadline from one entity type to another in the same state.